Claude Tag session transcripts, the records Anthropic stores of Claude's work in a Slack thread, channel, or direct message, keep content after it changes in Slack. If a transcript already includes a message or file, deleting or editing that item in Slack doesn't remove it from the transcript. Messages from other people in the conversation enter the transcript in the same way, guests' messages included, and they are held as the organization's data.